An architecture firm's internal tool should hand Claude a door-and-window schedule to build, plus a checklist to be judged against. The developer's first draft passes the checklist straight into the call that opens the session.

Claude Managed Agents (beta) handles this with an outcome, a stated goal that a separate grader scores against a rubric. An outcome isn't a session-create field, so `outcome`, `rubric` and `description` don't go on `sessions.create()`. Create a normal session, then send a `user.define_outcome` event. In Python:

```python
session = client.beta.sessions.create(
    agent=AGENT_ID,
    environment_id=ENVIRONMENT_ID,
    title="Door and window schedule",
)

client.beta.sessions.events.send(
    session_id=session.id,
    events=[
        {
            "type": "user.define_outcome",
            "description": "Build a door and window schedule in .xlsx",
            "rubric": RUBRIC,  # your grading criteria
        }
    ],
)
```

The agent starts working on receipt. To save a round trip, pass that same event in the session's `initial_events` array, where it still travels as an event.